Rashid, an IT admin at a construction software company, has entered his telemetry collector's address centrally and wants to trim the duplicate variables from the settings file that he still deploys. Several laptops run older builds.

He should wait. An organization that keeps Claude Code managed settings beside the Enterprise Admin Console leaves `CLAUDE_CODE_ENABLE_TELEMETRY` and the `OTEL_` variables in those managed settings until each computer has Claude Code 2.1.331. For a computer that uses `allowedAdminConsoleOrgUUIDs`, the threshold is 2.1.336. Earlier versions export only where these variables say, so **OTLP endpoint** on the **Telemetry & updates** page doesn't direct their export.

One more check comes before removal. If his collector requires a token and some sessions don't use the organization's connection, Rashid sets an **OTLP headers helper script** first.